Priya is organizing an internal brainstorming afternoon for her developers and needs a starter list of assistant ideas to put on the whiteboard, so that people are not facing a blank wall.

Anthropic's guide "Scaling agentic coding across your organization," which reflects insights as of August 2025, offers five examples of specialized agents that teams can build on agentic coding platforms like the Claude Code SDK:

1. Intelligent on-call automation, which monitors system health and handles routine incidents.
2. Migration and modernization specialists, built for specific technology transitions.
3. Continuous documentation engines, which update technical documentation as code changes.
4. Performance optimization agents, which find bottlenecks and implement optimizations.
5. Regulatory compliance agents, which audit codebases for compliance issues.

The guide presents these as a few examples and then asks readers, "What types of agents would you build?" Priya can write the five headings up and close with that same question.